**The SessionEnd hook in Claude Code**

SessionEnd is a hook, named for the end of a session, that Claude Code 1.0.85 introduced on August 19, 2025. It was extended in Claude Code 1.0.112 on September 12, 2025, which added `systemMessage` support for SessionEnd hooks. `systemMessage` is a field in hook JSON output for displaying warnings and context, first added in version 1.0.64 (July 30, 2025).